Selecting a model in Ruby can be done with a quoted symbol, and the Anthropic Ruby SDK allows it:

```ruby
anthropic = Anthropic::Client.new
anthropic.messages.create(
  max_tokens: 1024,
  messages: [{role: "user", content: "Hello, Claude"}],
  model: :"claude-opus-5-6"
)
```

Literals like this one are valid because the SDK types its enum parameters as "relaxed," taking either the literal value or the matching constant. Code that should retain tagged type information for Sorbet swaps `:"claude-opus-5-6"` for `Anthropic::Model::CLAUDE_OPUS_5_6`.